Tomás, a developer at a games studio, keeps his project in a folder on his laptop and runs an MCP server on the same machine. He wants Claude to work with both, while a designer on his team has no wish to connect her computer at all.

Both can have their way in the new unified Claude experience, shown as Chat and Cowork unified in Enterprise admin settings, because local access is optional. Tomás links his computer through the Claude desktop app, which lets Claude work with local folders, local MCP servers, and applications. The designer leaves hers unlinked, and her agentic work runs remotely in the cloud sandbox managed by Anthropic.

Linking isn't solely the member's decision: the organization's Computer access and device policies govern it, so Tomás depends on what his admins have set.